**Won't a small model just invent reasons when the PDF doesn't give any?**

My assumption is that if you ask a cheap sub-agent why sales moved, it'll make up a story. Did that happen in the Cookbook's Haiku recipe?

**Answer:** Not in the sample output of "Using Haiku as a sub-agent", the Claude Cookbook recipe written in Python. The Claude Haiku 5.5 call that processed Apple's Q4 FY23 PDF reached the heading Key Contributors to Changes in Net Sales and wrote "Not reported in this document." It gave its reason too: the pages held only the condensed consolidated financial statements, namely the Statement of Operations, Balance Sheet and Cash Flows. It supplied no explanations of its own under that heading. This describes one published run of Claude Haiku 5.5.